**Q: Which outside connections does the prior-auth-review-skill depend on?**

Three healthcare MCP connectors are required by the `prior-auth-review-skill` in anthropics/healthcare, and each supplies a different check during a prior authorization review. The CMS Coverage MCP Connector provides Medicare coverage policies, specifically NCDs and LCDs. The ICD-10 MCP Connector handles validation and lookup of diagnosis codes. The NPI MCP Connector verifies healthcare providers via NPPES. All three are prerequisites, and the skill points to `references/01-intake-assessment.md` for detailed tool usage, parameters and CMS web resources.